**Will our org-wide Claude Code settings carry over as the fallback when we switch to per-group mode?**

My understanding is that going from `organization` mode to `rbac_groups` mode copies the organization settings into the default settings. I've already written settings for one RBAC Group to prepare. Are we covered?

**Answer:** Not anymore. As soon as a group has Claude Code managed settings, the switch to `rbac_groups` mode stops making that copy. After the switch, anyone who isn't in an RBAC Group listed in `rbac_group_order`, the ordering of groups with settings, receives no settings at all, unless the default settings were already in place. Set the default settings yourself before you change modes. This behavior belongs to the Claude Code Managed Settings API, a beta for Claude Enterprise organizations only.